"Every request and action respects your existing permissions and your data stays protected." This claim appears on the Claude marketplace page for the Ashby plugin. The connection method that the page names is secure user-level OAuth, an authorization standard applied per user, which Ashby uses to link Claude with the user's live recruiting data.